The Microsoft 365 connector has to be added to a Claude Team or Enterprise organization before anyone connects:

1. Go to **Organization settings > Connectors** (claude.ai/admin-settings/connectors). Select **Add**, then **All available**. If **Add** isn't shown, open the directory from that page. Find **Microsoft 365**.
2. Choose an option such as **Connect for your team** or **Make available to org members**, which may be under **Admin**.
3. Read **Microsoft Entra Admin setup required**, select **I understand**, and continue.

The connector then appears on the **Connectors** page, but members can connect only after a Microsoft Entra Global Administrator approves it.